# Layered protections in Claude Cowork

Claude Cowork carries out multi-step tasks for users on paid Claude plans, and several layers limit what those tasks can touch. Each layer covers a different thing.

**Session isolation.** Claude's work takes place in an isolated environment on Anthropic's servers, apart from your computer and your network. Shell commands and any code Claude writes execute there. This protects your computer. It leaves unchanged whatever Claude can read or do through access you have granted.

**Controlled file and network access.** Reading and writing are confined to folders you've connected. Network access obeys the egress settings you've configured, meaning your rules for outbound traffic. Those settings don't apply to the web fetch tool, the web search tool, or MCPs, including Claude in Chrome.

**Permissions.** These work as they do in chat. You decide which MCPs connect to Claude, how often they ask for permission, and what internet access Claude has. One label can mislead: in Auto mode, where an automated check reviews actions, a tool set to "Needs approval" can run without asking you.

The stricter per-tool setting, "Always ask," is rolling out gradually on Pro, Max, Ultra, Team, and Enterprise plans, subject to organization settings on the last two. It binds one tool only. If a second tool, in that connector or another, reaches the same information, Claude may use it without a prompt. Set such tools to "Always ask" too, where the option exists.

**Your review.** Claude takes real actions on your behalf with the local files you grant, so check its planned actions before letting it proceed, particularly with sensitive files. Weigh your trust in an MCP or website carefully before extending access past Claude's default settings.